Only two Claude models have beta status for desktop control on Amazon Bedrock: Haiku 4.5 and Opus 4.7. A developer who prefers to stay out of beta on that platform can pick Haiku 5.5, Sonnet 5, Sonnet 5.5, Opus 4.8, Opus 5, Opus 5.5, Mythos 5, Mythos 5.1, Fable 5, or Fable 5.1. The feature in question is the computer use tool, called through the Messages API. This list does not describe Amazon Bedrock (bedrock-runtime), whose supported models are tracked on their own.